Names are easier to remember than IDs, but creating a session on self-hosted Claude Managed Agents takes the IDs of an agent and an environment. The Compose stack calls its environment `compose-sandbox`, and the quickstart's agent is `Quickstart agent`. You can turn each name into an ID by filtering list output from the `ant` CLI:

```bash
ant beta:environments list --format raw \
  --transform 'data.#(name=="compose-sandbox").id' --raw-output
ant beta:agents list --format raw \
  --transform 'data.#(name=="Quickstart agent").id' --raw-output
```

The filter is the `--transform` expression, used with `--format raw` and `--raw-output`.